On a small laptop screen, Fatima used to lose sight of the preview when choosing a Claude Code color theme. Out of habit, she also taps a number key to pick an entry, and after an update that tap stopped selecting anything.

Both observations trace to Claude Code 2.1.286, released on September 30, 2026. The theme picker became a scrolling list sized to fit the terminal, so it no longer pushes the preview off screen. The output style picker was improved too: it opens on the style you are currently using, where it previously opened on Default.

Number keys were dropped as a selection method in both pickers, so they pick neither a theme nor a style. Fatima needs to move through the list to the entry she wants.